# Help-desk reference: plugin connector messages in Claude Desktop on 3P

Claude Desktop on 3P (third-party) shows each remote MCP server from a plugin's `.mcp.json` as a connector. Ask the user for the exact wording of any message, because similar sentences lead to different checks.

**User-side steps**

- "Claude can't access `<server-name>`.": confirm that the user has signed in to the server.
- "Open a Code session that loads this connector, then try again": have the user start a local Code session that loads the plugin.

**Sign-in failures**

- "Claude can't sign you in to `<server-name>` through this plugin.": verify that `disableDeepLinkRegistration` isn't `true`, that `claude://` links open Claude Desktop, and that the server's entry is valid and has no `oauth.clientId`.
- "Claude couldn't sign you in to `<server-name>` through this plugin.": verify that the authorization server has a registration endpoint and accepts the redirect URI `claude://claude.ai/mcp-auth-callback/sdk`.
- "This connector is provided by a plugin, and you can't sign in to it here.": the entry uses a placeholder or `headersHelper`. Before Claude Desktop 19.28495.1, the message says "cannot". If Claude can't use the server, replace it with a managed MCP server, which is an entry in `managedMcpServers`.

**Policy messages**

- "Your organization’s policy may not allow `<server-name>` to run.": check that the plugin server lists, `allowedPluginMcpServers` and `deniedPluginMcpServers`, allow the server, and that its entry is valid.
- "Disabled by your organization" or "Your organization’s policy doesn’t allow `<server-name>` to run.": check whether `allowedPluginMcpServers` is an empty list.